**A teammate uses a Claude Security option that simply doesn't work on my machine. What should I check first?**

Start with the plugin's version. When a command or option of the Claude Security plugin doesn't work, confirm that you have version 0.13.1 or later installed.

Claude Code normally updates the plugin automatically, but it does not do so if auto-update is turned off. With auto-update off, your copy may be older than your teammate's. You can also update the plugin yourself instead of waiting for the automatic update.